**How-to: working with Claude Code the way Spotify's Niklas Gustavsson does**

These steps follow the routine that Niklas Gustavsson, Chief Architect and VP of Engineering at Spotify, described in his Office Hours interview with Boris Cherny. He considers it a "fairly vanilla" use of Claude Code. His remarks on repositories refer to Claude generally, with no model version given.

1. **Start in a terminal.** Gustavsson runs Claude Code in a bunch of Max sessions and usually has agents running in the background whenever he works.

2. **Open several tabs and split some into panes.** He keeps anywhere from 5 to 10 tabs, and uses panes because he likes having a terminal for diffs and similar tasks.

3. **Pair sessions with terminals.** His layout is a matrix of Claude sessions and matching terminals in a set of work trees.

4. **Keep standing sessions where most work happens.** Spotify has a few very large monorepos (repositories holding a great deal of code together), which it is gradually moving towards. Most of Gustavsson's work is there, so a few sessions and terminals usually stay running in them.

5. **Use temporary sessions elsewhere.** Thousands of small repositories, called polyrepos, remain at Spotify. When he dips into one, he opens a more temporary Claude session.

6. **Iterate on CLAUDE.md files.** Gustavsson originally worried about agents in monorepos, since prior tools had problems such as indexing and the backend exceeds 20 million lines of code. Claude turned out to work "amazingly well," though Spotify had to keep revising its CLAUDE.md files so that Claude understood the tooling in use.

One finding accompanies that result: Gustavsson said Spotify saw how good Claude is at looking at other code in the repository for inspiration on the problem at hand.